**I've shipped a few video apps but never on Zoom's Video SDK. Which calls give the host moderation controls like muting people, kicking someone, or handing over the host role?**

They are split between two objects in the Zoom Video SDK for Web, as the Zoom plugin's reference in anthropics/knowledge-work-plugins shows. Muting lives on the media stream: `muteAllAudio()` mutes everyone, and `muteAudio(userId)` and `unmuteAudio(userId)` target one participant. Removal and roles live on the client: `removeUser(userId)` removes a participant and is host only, `makeHost(userId)` transfers the host role, and `makeManager(userId)` makes someone a co-host.

```javascript
const stream = client.getMediaStream();

await stream.muteAllAudio();
await stream.muteAudio(userId);
await stream.unmuteAudio(userId);

await client.removeUser(userId);   // host only
await client.makeHost(userId);     // transfer host
await client.makeManager(userId);  // make co-host
```